`slack_channel_id` is a read-only String attribute of the entries in `items` returned by `anthropic_beta_claude_tag_bundle_targets`, a data source in the public beta Anthropic Terraform provider. It identifies the Slack channel that the Bundle is attached to, and its value starts with `slch_`. The attribute holds the channel object's `id`. It is not Slack's `channel_id`, despite the similar name.

```hcl
data "anthropic_beta_claude_tag_bundle_targets" "example" {
  bundle_id = "capp_..."
}

output "channels" {
  value = data.anthropic_beta_claude_tag_bundle_targets.example.items[*].slack_channel_id
}
```